Three top-level fields are mandatory when submitting a batch transcription job to Zoom: `input`, `output` and `config`. A caller may also add `reference_id`, `notifications.webhook_url` and `notifications.secret`, all of which are optional. The reply carries `job_id`, `state` and `submitted_at`. The call that follows this pattern is `POST /aiservices/scribe/jobs` in Zoom AI Services Scribe, described by the API reference in the partner-built Zoom plugin of Anthropic's knowledge-work-plugins repository.